# Troubleshooting a scheduled repository reviewer (Python Claude Agent SDK)

These entries cover the Claude Cookbook's read-only reviewer, which runs with `permission_mode="dontAsk"` and `allowed_tools=[f"Read(/{repo}/**)", "Glob", "Grep"]`, where `repo` is an absolute path.

**A Read call comes back as a tool error.** The `Read` grant covers only the repository path, and `dontAsk` denies a read outside it. If every read fails, check that the rendered rule starts with a double slash, since a single leading slash matches nothing.

**A file that appears to be inside the repository is denied.** The PreToolUse hook `deny_reads_outside_repo` checks every `Read`, `Grep` and `Glob` call and resolves symlinks in `file_path` or `path`. A link inside the repository that points outside it is refused.

**A Glob pattern is refused although Glob is allowed.** Bare `Glob` and `Grep` grants approve the whole tool, so the hook does the confining. It rejects patterns that begin with `/` or `~`, include a `..` segment, or contain `{`.

**The run raised `ResultError`.** Exceeding `max_turns` ends a run with the terminal result `error_max_turns`, and exceeding `max_budget_usd` ends it with `error_max_budget_usd`. The SDK raises either as `ResultError`, a type that requires `claude-agent-sdk` 0.2.140 or later.

**The cost was higher than `max_budget_usd`.** The run stops once spend has already passed the budget, so a cycle can finish over the cap.

**`StructuredOutput` appears in the run summary.** This entry is produced by `output_format`, the option that asks for a schema-matching reply. It is not part of the tool lists and does nothing but carry the reply.

**A follow-up does not remember the prior review.** Check `resume`. A scheduled follow-up needs the previous run's session id, while `None` is for a cold run.